**"This invitation isn't available" or "Page not found" on an artifact invitation**

A colleague from another of your company's organizations who sees either message may be signed in to the wrong place, such as a personal Claude account. They should switch to an organization under the same parent organization as yours and use an email address at a company-verified domain. If they can't comment, edit, or open a doc or sheet, check whether Artifacts is on in their own organization. These requirements apply to invitations within a parent organization, a beta Claude Enterprise feature.